Suppose you want a shorter skills list in the Claude apps and would like the option to get a skill back. That option exists for any skill you picked up by browsing the directory at claude.ai/customize/skills. Removing such a skill takes it off your list, and you can add it again at a later time. In claude.ai or the Claude desktop app, the command is **Remove** or **Delete**, whichever the menu at the top of the skill's page shows.